An endpoint's `enabled_events` names the event types it subscribes to in organization webhooks, a Claude API beta, and you fill it in when creating or updating the endpoint. Among the choices are encryption key events, which report that your key management service (KMS) keeps refusing a customer-managed encryption key or that the key works again. Customer-owned storage events are another group: they report that one of your buckets failed Anthropic's daily check, or passed it again.